**Supplying environment variables to a managed stdio MCP server in Claude Desktop**

*We push a stdio MCP server to Claude Desktop through `managedMcpServers`. Its environment variables change over time. Can a script generate them, and how long is the output cached?*

Claude Desktop v1.21459.0 (2026-07-14) added two subfields for this on `managedMcpServers` entries. The first, `envHelper`, is a string that names a helper executable. That executable prints the environment variables as JSON for the managed stdio server.

The second, `envHelperTtlSec`, is an integer that caps the age of a cached `envHelper` result, in seconds. Its default is 300, so a cached result can be up to five minutes old unless you change it. If your values change more often than that, set a lower number on the same entry.